Does Claude Code come with no Agent Skills at all, given that the pre-built PowerPoint, Excel, Word and PDF ones are missing? It does come with some. The exclusion covers those four document Skills, and Claude Code ships with its own set of built-in commands and Skills regardless. Among the bundled items is an open-source one called the Claude API skill.